**Update marketplace**, on the **Marketplaces** tab of Claude Code's `/plugin` panel, updates the plugins installed from a marketplace but skips two kinds: a plugin with a `command` source, and a plugin whose marketplace entry sets a `headersHelper` command. Update those individually, either from the plugin's view on the **Installed** tab or from your shell:

```bash
claude plugin update <plugin>@<marketplace>
```